**Totals in Claude for Manufacturing**

Claude for Manufacturing's shared guidance, "Absent is not zero, and stale is not current," sets two rules for totals. A constrained or paginated call, meaning one that returns only a limited slice of the data, describes its own slice and never the whole, so totals come from an unconstrained source or are labelled as partial. And when a payload offers both a summary and the rows it was computed from, the skill totals the rows, because "a summary is a convenience, not a source."